The OAuth server role falls to your own login page when an app waiting on Sign in with Claude (beta) opens that page, as [RFC 8252](https://www.rfc-editor.org/rfc/rfc8252) describes. The page hands the app only a single-use code, and only by redirecting to a registered URI that the app receives on the device. It matches that URI exactly, except for a local URI's port. Should an HTTPS URI open in a browser instead of the app, that URI's server discards the code and redirects to an error page.